The welcome screen of a beekeeping-records app has a new button meant to take members to the app's connector in Claude. The design is finished, but the link is still a placeholder, and the developer needs the exact address.

That address is the connector's listing URL in Claude's Connectors Directory, and it follows one pattern:

```text
https://claude.ai/directory/connectors/SLUG
```

`SLUG` stands for the slug of your own listing. If the beekeeping listing's slug were `hive-records`, the button would point to `https://claude.ai/directory/connectors/hive-records`.

Label the button **Connect to Claude** and show it on the page that follows sign-in. It's needed because signing in to your product, including through the beta feature for signing in with Claude, doesn't add the connector to the person's Claude.